Whether credentials for an MCP tunnel are provisioned automatically through Workload Identity Federation or supplied by hand as Kubernetes Secrets, the final installation step on the cluster is one and the same command. MCP tunnels on Claude Platform are in research preview, and Anthropic publishes their Helm chart at an OCI address. The two paths use different `values.yaml` contents, but both finish with this `helm install` of chart version 2.1.0:

```bash
helm install mcp-tunnel \
  oci://us-docker.pkg.dev/anthropic-public-registry/charts/mcp-tunnel \
  --version 2.1.0 \
  --namespace mcp-tunnel --create-namespace \
  -f values.yaml
```